**Two behaviors taught by "Build an agent that thinks across tool calls"**

Among Anthropic's Claude Platform thinking examples, "Build an agent that thinks across tool calls" is the one that constructs a small inventory agent. The finished agent shows two behaviors:

1. It reasons between tool calls.
2. It keeps its reasoning from one turn to the next.

The first behavior concerns the gaps between calls to tools, and the second concerns continuity across the turns of a conversation. A developer who follows the example builds both into the same agent.